An organization may want to end a member's Claude sessions without taking away their membership. The Claude API offers a call for this: it ends the person's sign-in sessions and drops their trusted devices in every place they use Claude, including other organizations and individual plans, yet the person remains a member. The call is `POST /v1/organizations/users/{user_id}/sign_out`, the beta Sign Out User endpoint.